`inferenceBedrockSsoStartUrl` ("AWS SSO start URL") is a string key in Claude Desktop on 3P, available since version 1.6259.0, that enables AWS sign-in inside the app without the AWS CLI. It is set alongside three other SSO keys. `inferenceBedrockSsoRegion` is the IAM Identity Center home region, `inferenceBedrockSsoAccountId` is the 12-digit AWS account ID assigned to users in IAM Identity Center, and `inferenceBedrockSsoRoleName` is the permission set that lets users run Claude in that account. A value delivered by a bootstrap server may need user approval first.